`content_block_stop` is the event that ends each tool call in a streamed Claude API response. An agent loop can start an independent, read-only tool as soon as that call's event arrives, without waiting for the rest of the response. The normal rule is to check the response's stop reason before running a tool. Starting early is a deliberate exception to that rule, and for this reason it is limited to read-only tools.